**Am I right that Zoom has UI Toolkit sample apps for frameworks other than React? Also, where's the package and documentation?**

You're right. The Zoom plugin's pre-built video UI guide links Zoom's GitHub samples for the Zoom Video SDK UI Toolkit in four flavors: React (`videosdk-zoom-ui-toolkit-react-sample`), Vue.js (`videosdk-zoom-ui-toolkit-vuejs-sample`), Angular (`videosdk-zoom-ui-toolkit-angular-sample`) and plain JavaScript (`videosdk-zoom-ui-toolkit-javascript-sample`), all under github.com/zoom. The toolkit is published on npm as `@zoom/videosdk-zoom-ui-toolkit`. A live demo is available at https://sdk.zoom.com/videosdk-uitoolkit, and the official documentation is at https://developers.zoom.us/docs/video-sdk/web/ui-toolkit/.